**Typing `@Claude` in Slack shows no Claude app**

Someone starts a Slack message with `@Claude` and sees no entry for **Claude** carrying an **APP** badge. This symptom means that the workspace does not have the Claude app installed, so Claude Tag (Claude in Slack) cannot be mentioned there yet. The fix is to ask a Slack admin to install the app. A mention that sends but gets no reply is a different problem, and that one goes to the Claude organization admin.